Compliance API endpoints for users, groups, roles, chats, files, and projects return errors for a linked Claude Console organization with Enterprise Frontier Safeguards while its Claude Enterprise parent organization has the Compliance API off. The error depends on the key. A Console Admin API key receives a 403, because that key type can't carry the scopes these endpoints need. A key that does hold the right scopes receives a 400 error, "Compliance API not enabled".